A laundromat chain's developer has generated a new GitHub token while an agent session is open on the machine-status dashboard's code. He saved only the session object, so he has nothing that points at the mounted repository itself. In Claude Managed Agents (beta), a mounted repository is a session resource with its own ID, and swapping its token takes two PHP SDK calls. The first lists the session's resources to find that ID, and the second updates the resource:

```php
$listed = $client->beta->sessions->resources->list($session->id);
$repoResourceId = $listed->data[0]->id;

$client->beta->sessions->resources->update(
    $repoResourceId,
    sessionID: $session->id,
    authorizationToken: 'ghp_your_new_github_token',
);
```

`data[0]` is right when the repository is the first entry. With several resources attached, go through `$listed->data` and check each entry's `type`, keeping in mind that `memory_store` entries have no `id`.